**A `deploy` skill for Claude Code**

The `deploy` skill below is a Claude Code `SKILL.md` that Claude can't run automatically, because its frontmatter sets `disable-model-invocation: true`. `$ARGUMENTS` expands to the arguments passed when the skill is invoked.

```yaml
---
name: deploy
description: Deploy the application to production
disable-model-invocation: true
---

Deploy $ARGUMENTS to production:

1. Run the test suite
2. Build the application
3. Push to the deployment target
4. Verify the deployment succeeded
```

If Claude attempts to run it when the user's message lacks `/deploy` as a separate word with no punctuation attached, Claude Code blocks the call. The user runs `/deploy` to deploy.